**Q: I'm fairly new to Claude Code. It tried to run a shell command that used a variable holding a huge chunk of text, and the command got denied. Why would the length matter, and what should I do?**

That denial is intended behavior as of Claude Code 2.1.327. The release changed the handling of Bash commands whose variables expand to very long text: such commands are now denied. What counts is the text a variable expands to, so a command that looks short as written can still be affected.

The denial comes with a message that offers two ways forward, which are to use shorter values or to use a file. The 2.1.327 changelog says only "very long text" and gives no exact length limit.